**Code review: finding a Claude Enterprise custom role by name**

A pull request adds a Python helper that locates a custom role in a Claude Enterprise organization through the Admin API. The role in question was provisioned by Anthropic, and the author copied its label from the claude.ai interface into a config value.

```python
client = anthropic.Anthropic()

target = None
for role in client.beta.organization.rbac_roles.list(limit=20):
    if role.display_name == CONFIGURED_LABEL:
        target = role
```

**Comment 1: the match key is unstable.** The call itself is right. It maps to `GET /v1/organizations/rbac_roles` and yields `rbac_role` objects with `id`, `display_name`, `created_at` and `updated_at`; the raw response wraps them in `data` next to `has_more` and `next_page`. The comparison is the problem. An Anthropic-provisioned role can have a `display_name` that differs from what claude.ai displays, so this loop may never match. Even if it matches today, Anthropic might rename the role.

**Comment 2: save the ID and fetch directly.** Run the list once, record the role's `id` in config, and then use `GET /v1/organizations/rbac_roles/{rbac_role_id}`, which returns a single role:

```python
client = anthropic.Anthropic()

role = client.beta.organization.rbac_roles.retrieve("rbac_role_01CdEfGhIjKlMnOpQrStUv")

print(f"id: {role.id}")
print(f"display_name: {role.display_name}")
```

`display_name` is still the field to print for people reading the output.

**Comment 3: key requirements.** The PR description asks whether write access is needed. It is not. Both the list and the retrieve call accept the `read:members` scope, as does the permissions listing, and all three work with an organization-level key.